**One extra step for keys scoped to the whole organization**

Moving an official OpenAI SDK client over to Claude starts with swapping the OpenAI key for a Developer API key from the Claude Console, aiming the base URL at the Claude API and naming a Claude model. The type of key decides whether anything remains. With an organization-scoped personal key or service account key, each request through the OpenAI SDK compatibility layer needs an additional header. Configuring it once as a client default header covers every call. Its name is `anthropic-workspace-id`.